# Reference card: prompt cache prices for Claude Opus 5.5 and Claude Sonnet 5.5

Prompt caching on the Claude API stores a repeated prefix. A *write* puts the prefix in the cache for 5 minutes or 1 hour, and a *read* reuses it. List prices in USD per million tokens:

| Token type | Claude Opus 5.5 | Claude Sonnet 5.5 |
| --- | --- | --- |
| Input | $4 | $2 |
| 5-minute cache write | $5 | $2.50 |
| 1-hour cache write | $8 | $4 |
| Cache read | $0.20 | $0.10 |
| Output | $20 | $10 |

Every Claude Sonnet 5.5 price is half the matching Claude Opus 5.5 price. Other models have their own cache-read prices.

**Break-even between the two durations.** The 1-hour write costs more up front but survives pauses that would expire a 5-minute entry. On a 20-issue triage job, Anthropic computed the share of paused turns at which the two settings cost the same. The median across sessions was 3.1% to 3.2% of turns on Claude Opus 5.5, about 3.1% on Claude Sonnet 5.5, and about 3.3% on the earlier Claude Sonnet 5.

**A third option on Claude Opus 5.5.** Keep-alive requests, sent with `max_tokens: 1`, refresh the 5-minute entry during a pause. Compared with the 1-hour setting:

| Pause pattern | Keep-alive cost |
| --- | --- |
| 5% and 10% of turns, `medium` effort (the default) | 8% to 13% less |
| 5% and 10% of turns, `high` effort | 10% to 18% less |
| Every turn, 6 minutes | 4% to 6% more |
| Every turn, 20 minutes | 9% to 10% more |
| Every turn, 45 minutes | 56% to 58% more |